The per-model rate-limit bucket of an advisor model is shared: calls made through the Claude API's advisor tool (beta) draw from the same bucket as direct API calls to that model. The consequence of hitting a limit depends on whose limit it is. When the advisor is rate-limited, the only sign is a `too_many_requests` error inside the tool result. When the executor, the model that does the task and asks for advice, is rate-limited, the whole request fails with HTTP 429.